For a year, every engineer at Tomás's robotics company ran Claude Code under the same centrally controlled configuration. Recently the firmware and web teams seem to have different ones, and Tomás, back from leave, wants to know whether the whole approach changed.

Claude Code managed settings have a serving mode. An organization can switch it between a single organization-wide settings document and group-based profiles, where user groups are mapped to settings profiles. The Claude Compliance API records such a switch as the activity `org_claude_code_managed_settings_mode_updated`.

```http
GET /v1/compliance/activities?activity_types[]=org_claude_code_managed_settings_mode_updated
```

The result gives Tomás the `actor` and the modes before and after the switch. Changes to which group gets which profile are a different type, `org_claude_code_managed_settings_assignments_updated`, so this filter does not return them.